`getShareCanvas()` on the share action is the first step in subscribing to a screen share with the Zoom Video SDK Canvas API on Windows. The canvas comes from `pShareAction`, not from the user. After a null check, the app subscribes with its window handle, `shareWindow_`, and a result of `ZoomVideoSDKErrors_Success` means it worked:

```cpp
IZoomVideoSDKCanvas* shareCanvas = pShareAction->getShareCanvas();
if (!shareCanvas) {
    return;
}
ZoomVideoSDKErrors ret = shareCanvas->subscribeWithView(
    shareWindow_,
    ZoomVideoSDKVideoAspect_Original
);
```